**Q: As an admin I push server-managed settings to Claude Code. Which sandbox-related ones wait for approval before taking effect?**

Claude Code 2.1.251 made four kinds of server-managed settings require approval before they apply. These are settings that:

- terminate sandbox TLS,
- route sandbox traffic through your own proxy,
- inject credentials, or
- weaken sandbox isolation.

A setting in any of those categories doesn't apply until it has been approved. The same release improved the managed settings approval dialog, which lists only the settings that changed since the user last approved them. Someone who has already approved your settings sees just the differences the next time the dialog appears.